**Q: One Messages API call, but my OpenTelemetry trace shows two model requests and a web search under it. Why?**

The Claude API breaks down the work that it does for a request. Its server span for creating a message, `anthropic.messages.create`, gets one `anthropic.model_request` child per model request. It also gets a tool span each time the API itself runs a server tool or an MCP connector tool. If the API runs web search between two model requests, the trace looks like this:

```text
anthropic.messages.create (SERVER)
  anthropic.model_request
  anthropic.tool_use web_search
  anthropic.model_request
```

All three children belong to the single call that you made, with `anthropic.tool_use web_search` marking the step where the API ran the tool.